CMA Memory, where CMA stands for Claude Managed Agents, appeared in the Anthropic Go SDK as a public beta in version 1.38.0, released on 2026-04-23. A beta header named `agent-memory-2026-07-22` was added later, in version 1.56.0 on 2026-07-02. The date inside the header's name differs from the release date of the SDK version that introduced it.